A laundromat franchise once spent an afternoon chasing a puzzle: every request from Claude to the machine status service failed after a certificate change, while the deployment reported nothing wrong. The developer now wants a test that would have caught it beforehand.

That symptom is what an untrusted certificate looks like on a Claude Enterprise MCP tunnel with your own certificates. The proxy can't detect a server certificate that the tunnel doesn't trust, so the tunnel stack looks healthy while each request fails.

The test is a check of every server certificate you issue, before deployment, in two parts. First, confirm that the certificate authority (CA) is active on the tunnel, by having an Owner find its fingerprint on the tunnel's page. Skip that only if you added the CA earlier in the same task. Second, check the certificate and its key with OpenSSL 3.